Opening her agency's Claude settings one morning, systems administrator Ngozi finds two values flagged that she saved months ago: a collector address ending in `/v1/logs` and a folder entry written as `Projects/reports`.

These are warnings that Claude for Government release 2026.12.02.1 added to the **Config** page. One appears when a **Telemetry endpoint** ends in `/v1/logs`, `/v1/metrics`, or `/v1/traces`. The other appears when an **Allowed workspace folders** entry doesn't start with `~`, `/`, a drive letter, or a folder variable such as `%OneDrive%`. Values saved before the release show the warning too, which explains why her old entries are flagged. A warning doesn't block anything, because the value still saves. Ngozi therefore has to review each flagged value herself. She rewrites the folder as `~/Projects/reports`, which starts with one of the expected prefixes, and goes back over the endpoint address.